**I'm routing backend OAuth calls through a Claude Platform MCP tunnel but keeping login on our public host. Which discovery fields go to which hostname?**

Only `authorization_endpoint` points at your existing allowlisted hostname, because the user's browser requests it. Everything else points at the tunnel, where Anthropic's back end reaches it. With a proxy route named `auth` for the authorization server, return this from its `/.well-known/oauth-authorization-server`:

```json
{
  "issuer": "https://auth.<tunnel-domain>",
  "authorization_endpoint": "https://<your-allowlisted-host>/authorize",
  "token_endpoint": "https://auth.<tunnel-domain>/token",
  "registration_endpoint": "https://auth.<tunnel-domain>/register",
  "code_challenge_methods_supported": ["S256"]
}
```

The `issuer`, token endpoint and registration endpoint all share the tunnel host. This split-endpoint arrangement applies to MCP tunnels, in research preview on Claude Platform.